**Adding a workspace to a service account from Rust**

Starting from a service account's ID, a Rust program adds a workspace to that account with `POST /v1/organizations/service_accounts/{service_account_id}/workspaces` and receives a `ServiceAccountWorkspaceMember`. The account's workspaces come back from a `GET` on the same path as `Page<ServiceAccountWorkspaceMember>`. Taking a workspace away is `DELETE /v1/organizations/service_accounts/{service_account_id}/workspaces/{workspace_id}`, which returns `WorkspaceRemoveResponse`. The Anthropic Rust SDK exposes the three operations as `add(WorkspaceAddParams)`, `list(WorkspaceListParams)` and `remove(WorkspaceRemoveParams)` on `client.organization().service_accounts().workspaces()`.

```rust
// WorkspaceAddParams -> ServiceAccountWorkspaceMember
client.organization().service_accounts().workspaces().add(add_params).await
// WorkspaceRemoveParams -> WorkspaceRemoveResponse
client.organization().service_accounts().workspaces().remove(remove_params).await
```